An alerting system that reports a production problem, a CI pipeline whose run has failed, and an internal tool can share one need: starting a Claude Code session from code. These three kinds of systems are the typical callers of the experimental routine fire endpoint of Claude Code on the web. They POST to `/v1/claude_code/routines/{routine_id}/fire` on `api.anthropic.com`, which triggers a routine (a saved prompt, repositories, and connectors) created beforehand.